**Replacing copy-and-paste between prompts with a loop**

Rosa edits a trade newsletter. For each article she runs a prompt, copies the answer, pastes it under the next prompt and repeats. She knows a little Python and wants that handoff automated.

This is prompt chaining, where each step builds on the previous result. The Claude Cookbook notebook "Basic workflows" (December 19, 2024) has a sample function for it:

```python
from util import llm_call

def chain(input: str, prompts: list[str]) -> str:
    result = input
    for i, prompt in enumerate(prompts, 1):
        print(f"\nStep {i}:")
        result = llm_call(f"{prompt}\nInput: {result}")
        print(result)
    return result
```

`result` starts as Rosa's article. On every pass, the helper `llm_call` sends the current prompt followed by `Input:` and the latest `result`, then the answer overwrites `result`. Each step is printed, so she can read the intermediate output, and the last answer is returned. The function is a demonstration, not production code.